**Q: Has anyone outside the McGovern Foundation said what Grant Guardian changed for them?**

Sabra Williams, IT Manager at the United Way of Greater Philadelphia and Southern New Jersey, has. In Anthropic's case study on the Patrick J. McGovern Foundation, she said that Grant Guardian, the foundation's Claude-based tool for reviewing nonprofit finances, saved her organization "significant time and money" compared with its previous manual process. The organization had relied on volunteers and consultants because its internal team couldn't manage the entire due diligence workload of its portfolio alone. "With Grant Guardian, we were able to handle it quickly ourselves, freeing up time across our entire staff," she said.